Postiz, a social media automation plugin for Claude Code, offers platform-specific settings discovery, which means looking up options that belong to one particular platform. Its claude.com marketplace listing gives Reddit flairs and YouTube playlists as examples of such settings. One of the suggested prompts shows the feature in use: "What Reddit flairs are available for my connected subreddit?"